The agent-written workflow is what lies behind a dynamic workflow run in Claude Managed Agents, a background run in which many agents work in phases. The agent is its author, and the developer is able to read it. That reading has a set place in any tuning effort: it comes first, ahead of every change intended to cut the run's cost, speed it up or improve its results.